**How long does a CA stay trusted on a Claude Enterprise MCP tunnel? Is it tied to the token that added it?**

The two are separate. A certificate authority (CA) added to the tunnel stays trusted after you revoke the token that added it, and it keeps that trust until an Owner (the Owner or Primary Owner role) revokes the CA itself. Anthropic verifies your proxy's server certificate against the tunnel's CA certificates that aren't revoked or expired.

Consider an attacker who gets a connect token and a setup token and adds a CA of their own. Revoking the setup token afterward leaves that CA trusted. Check **Certificates** on the tunnel's page as well, because Anthropic sends no email about a CA change.